Diego has written the function in his MCP client that turns tool arguments into header text, and he wants known input and output pairs for his unit tests instead of guessing.

The Model Context Protocol (MCP) Streamable HTTP transport, version 2026-07-28, gives reference cases for `Mcp-Param-{Name}` headers, which mirror tool parameters marked `x-mcp-header`. Safe ASCII passes through, and unsafe values are Base64-encoded between `=?base64?` and `?=`.

| Input | Why | Expected header |
| - | - | - |
| `"us-west1"` | Plain ASCII | `Mcp-Param-Region: us-west1` |
| `"Hello, 世界"` | Non-ASCII characters | `Mcp-Param-Greeting: =?base64?SGVsbG8sIOS4lueVjA==?=` |
| `" padded "` | Spaces at the start and end | `Mcp-Param-Text: =?base64?IHBhZGRlZCA=?=` |
| `"line1\nline2"` | Newline | `Mcp-Param-Text: =?base64?bGluZTEKbGluZTI=?=` |

The third row catches a bug in Diego's code, which had left `" padded "` unencoded because it contains only ASCII.